A security analyst at a retailer spends her Fridays asking developers whether reported bugs were ever patched, then closing tickets by hand. Sometimes a closed bug creeps back in and nobody notices.

Claude Security, in the version Anthropic announced on October 21, 2026, does this bookkeeping itself. It checks open findings against the code that changed and marks them fixed when the fix lands. Where the fix was made doesn't matter: the team may have fixed it in Claude Code or in a separate process. Anthropic's reasoning is that most fixes happen outside the tool that found the issue. If Claude Security finds the same issue again later, the finding reopens automatically. The release is in public beta for Claude Enterprise customers.